The general counsel of a small software company has a team of three and a growing backlog. She wants to know which parts of legal work an AI company hands to its own model, and where its lawyers stay involved.

Anthropic's guide "How Anthropic's Legal team uses Claude" describes four Claude-powered workflows that its legal team has built into daily practice. They are marketing review, outside business activity review, privacy impact assessments, and contract redlining.

Two traits connect the four. Each workflow targets work that follows a standard shape, such as a form checked against a policy or a contract compared with an earlier version. Each one is also reviewed by a lawyer before anything moves downstream. For the general counsel, the pattern to look for in her own backlog is repeatable work that a lawyer can still check at the end.